`make_options` in `merchant_agent_sdk`, the package that runs the anthropics/commerce-agents merchant agent on the Claude Agent SDK, controls what the Claude Code CLI adds to a conversation. It prevents the CLI from loading any `CLAUDE.md` file located above the working directory. It also sets `verbatim_prompts` and switches file mentions off, with the result that user text reaches the model exactly as written.